**Q: I want the Browser Toolset Quickstart to visit any site, so I'll set `ALLOWED_DOMAINS` to an empty string. That turns the restriction off, doesn't it?**

It does the opposite: when `ALLOWED_DOMAINS` is set but empty, it admits no host. The `run` script of the Browser Toolset Quickstart (anthropics/claude-quickstarts) passes the toolset an example URL policy, named `example_policy` in `run.py` and `examplePolicy` in `run.ts`. That policy admits only the empty tab and http(s) pages on the hosts listed in `ALLOWED_DOMAINS`, subdomains included. The variable is a comma-separated list and defaults to `example.com,iana.org`. To reach other sites, list their hosts. The example shows where a policy goes and is not a production policy; the SDK guide "Running a browser toolset safely" covers what yours needs.